Two different issuer URLs exist for a Microsoft Entra tenant, but only one JWKS stands behind them. Tokens in v2.0 format name `https://login.microsoftonline.com/<TENANT_ID>/v2.0`, while v1.0 tokens name `https://sts.windows.net/<TENANT_ID>/`. An Azure developer who registers the tenant with Anthropic for Workload Identity Federation has to pick the URL that the Claude API workload's tokens carry, yet the `jwks` setting on the federation issuer needs no version-specific change. In both cases it can remain in discovery mode.